**Q: My config file sets `protocolEra`, and I want to try a different value for one MCP Inspector run without editing the file. Possible?**

Yes, from the CLI or TUI. The flag is `--protocol-era <era>`, which sets the protocol era the MCP Inspector negotiates. It takes one of three values: `legacy`, `auto` or `modern`. The CLI and TUI let the flag override a file's `protocolEra`. The web client doesn't: there it requires an ad-hoc target, a single server named directly by command or URL.

```bash
# TUI: overrides protocolEra from the file
mcp-inspector --tui --config ./servers.json --protocol-era modern

# web client: ad-hoc target required
mcp-inspector --server-url https://api.example.com/mcp --transport http --protocol-era legacy
```